An expired gateway API token, or a new URL handed out by IT, calls for a fresh sign-in to the Claude add-in in Excel, PowerPoint, Word or Outlook. Whether the add-in connects through an LLM gateway or directly to Amazon Bedrock, Vertex AI or Microsoft Foundry, the user ends the current session and enters the new credentials. Ending the session erases saved Claude for Outlook conversations along with the writing style data. To do it, the user selects More options and then Logout.